# Acceptance checklist for a freshly built local MCP tunnel

Run this checklist after writing the files for the MCP tunnels quickstart on Claude Platform, a research preview feature that connects Claude to a private MCP server. The stack has a proxy (`mcp-proxy`), the tunnel container (`cloudflared`) and a sample server that exposes one tool named `hello`.

**Check 1: the containers are launched.**

```bash
docker compose up -d
```

**Check 2: the proxy loaded its route.**

```bash
docker compose logs mcp-proxy | grep "route configured"
```

The check passes on one matching line, for the `echo` route.

**Check 3: the tunnel connected.**

```bash
docker compose logs cloudflared | grep "Registered tunnel connection"
```

The check passes on four matching lines. In Windows PowerShell, checks 2 and 3 pipe to `Select-String` in place of `grep`.

Empty output right after launch is not yet a failure. Startup lasts a few seconds, so repeat the two log commands before judging the result.

**Check 4: the Claude Console card is read correctly.** When the tunneled server is attached to an agent in the Console, its card may show **Connect** or **Needs vault**. The sample server asks for no authentication, so neither label needs action.

**Check 5: Claude calls the tool.** In a Console session whose agent uses the tunnel, send this message:

> Use the hello tool to greet tunnel.

The check passes when a tool call appears and its result follows. At that point the tunnel is verified from end to end.